CSS frameworks hide the underlying CSS behind their own class names, and Anthropic's article "Build responsive web layouts" (October 10, 2025) notes that this abstraction can make layout issues harder to debug. Its example is Tailwind: when a Tailwind layout breaks at a specific viewport width, finding out why requires translating the utility classes back into the CSS properties they stand for and then understanding how those properties interact.